Understand, design, implement, review: for a large job, `claude-opus-5-6` can issue each of these as its own call to the custom `Workflow` fan-out tool and read what comes back before starting the next. Anthropic's orchestration mode example, written with the Python SDK for the Claude API, calls this multiphase sequencing in the tool's description. Sending a second wave of agents to test the first wave's findings against the underlying material is listed there as adversarial verification. Assigning one agent to search for whatever the rest overlooked is listed as a completeness critic. Together these are the description's three quality patterns.